**Why cloud scheduled tasks run with Cloud sessions turned off**

Switching off **Cloud sessions** for Claude Code doesn't stop developers' cloud scheduled tasks in a Claude Enterprise organization under the unified HIPAA configuration. Those tasks follow a different control, and enabling it also triggers catch-up runs: each task that came due in the meantime executes a single time, between seconds and about an hour later. Organizations that want cloud scheduled tasks turn this control on, and all others keep it off. It is the **Scheduled tasks** toggle at Organization settings > Capabilities > Automation.